Suppose a user wants Claude to post in Teams, update a SharePoint or OneDrive file, send or organize Outlook email, manage a draft or calendar event, or adjust mailbox settings. With a work or school account, those actions become available through the Microsoft 365 connector once the organization enables its write tools. A request to add someone to a team or alter Teams permissions or settings is outside what these tools do, because Claude's write access in Teams covers sending messages.